A podcast transcription service written in TypeScript calls Claude through `new AnthropicAws()` from `@anthropic-ai/aws-sdk`. The server has a role attached, yet calls keep going out under an old developer identity. The maintainer finds leftover access keys exported in the startup script.

The Claude Platform on AWS client picks credentials by the standard AWS precedence chain, in this order:

1. Explicit constructor arguments.
2. The environment variables `AWS_ACCESS_KEY_ID`, `AWS_SECRET_ACCESS_KEY` and `AWS_SESSION_TOKEN`.
3. The shared profile.
4. An assumed role or instance metadata.

Environment variables sit in second place and the role comes last, which explains why the forgotten keys won. Removing those exports lets the client move down the chain. If no shared profile supplies credentials either, it reaches the assumed role or instance metadata. Going the other way, credentials passed as constructor arguments take priority over everything else.